**Could a locked-down coordinator get around its web restrictions just by delegating to a more permissive agent? Asking about Claude Managed Agents.**

No. In multiagent sessions (beta), web tool domain lists layer and never widen. When a roster agent (one the coordinator can delegate to) calls `web_search` or `web_fetch`, the call is bound by three sets of rules together: the agent's own `allowed_domains` / `blocked_domains`, those of every agent that called it, and the coordinator's current lists.

A subagent with a generous allow-list therefore reaches only what its callers also permit. One practical consequence is that each roster agent's allow-list should sit inside the coordinator's. If the two lists share no domain, the tool is still present, but every call fails with `url_not_allowed`.